The first test run of a crossword-hint feature crashed before any hint reached the screen. Its developer, working in Ruby with the Anthropic SDK, wanted hints to appear word by word and had added `stream: true` to the existing `client.messages.create` call. The result was an `ArgumentError`.

That error is expected. In the Anthropic Ruby SDK, `client.messages.create(..., stream: true)` raises `ArgumentError`. Streaming, which delivers a Claude API response in pieces as it arrives, has its own method, `client.messages.stream`. The fix is to change the method name and remove the flag:

```ruby
stream = client.messages.stream(
  model: :"claude-opus-5-6",
  max_tokens: 64000,
  messages: [{ role: "user", content: "Hint for 'river in Egypt', four letters" }]
)

stream.text.each { |text| print(text) }
```

Here `client` is the SDK client, and each piece of the hint prints as it comes in.